# Worked Example: Starting an OAuth Feature with `/feature-dev`

A developer using the Feature Development Plugin from the GitHub repository anthropics/claude-plugins-official types:

```bash
/feature-dev Add user authentication with OAuth
```

The command, described as "Guided feature development with codebase understanding and architecture focus," is defined in `plugins/feature-dev/commands/feature-dev.md`. The text after the command name is its optional feature description, and `$ARGUMENTS` carries it into the prompt as the initial request. Running `/feature-dev` alone is also valid.

**Discovery.** Claude's first assigned action is to build a todo list covering every phase. Should the OAuth request prove unclear, the instructions call for three questions: which problem is being solved, what the feature should do, and which constraints or requirements exist. Claude then restates what it understood and checks that summary with the developer.

**Codebase Exploration.** Next come 2-3 code-explorer agents, launched in parallel. Each must trace the code comprehensively, looking at abstractions, architecture and flow of control, and each takes a different aspect, for instance similar features, high-level understanding, architecture or user experience. Two of the command's example prompts read:

```
"Find features similar to [feature] and trace through their implementation comprehensively"
"Map the architecture and abstractions for [feature area], tracing through the code comprehensively"
```

Here the bracketed placeholders would be filled with the authentication feature and its area.

**Clarifying Questions.** Suppose Claude's list includes a question about error handling, and the developer responds, "whatever you think is best." The command covers this exact reply. Claude is to offer its own recommendation and get the developer's explicit confirmation of it.